**Which Claude Haiku 5.5 tier for a 300,000-character lease?**

*300k characters. Standard Haiku 5.5 rates?*

Probably not. Anthropic's legal summarization guide estimates an agreement of 300,000 characters at about 108,000 input tokens. That exceeds 100,000 tokens, the point above which Claude Haiku 5.5 switches to its long-prompt prices of $0.50 USD per million input tokens and $2.50 USD per million output tokens. The lower rates of $0.10 USD and $0.50 USD apply only to prompts at or under 100,000 tokens. The 108,000 figure was scaled from one sample sublease, so confirm it for your own lease by running token counting with the model set to `claude-haiku-5-5`. The count tells you which prices apply.